**Can Claude call more than one tool in a single reply, or is it strictly one tool per turn?**

It isn't limited to one. With tool calling, Claude can put multiple tool use blocks in a single assistant message. A tool use block is the part of Claude's reply that asks your code to run a particular tool. Several blocks in one message let Claude run several tools in parallel instead of making a separate request for each. Asked for two reminders on Jan 1, the ideal reply holds two `set_reminder` tool uses, one for "Taxes due" and one for "Doctors appointment".

The caveat comes from the Claude Academy course "Claude with Google Cloud's Vertex AI": getting Claude to do this consistently can be challenging in practice.